**Prompt evaluation workflows come in many forms**

Prompt evaluation workflows, which measure how well a prompt for Claude performs, have no single required construction. They can be assembled in many different ways, and various tools exist for them, both open source and paid. A typical one follows a core process of five steps: draft a prompt, create an evaluation dataset, feed the prompts through Claude, grade the responses, then change the prompt and repeat. Understanding that core helps a developer start small and scale up as needed.